An oncologist's trial asks how long patients go before their disease progresses, so neither an average change nor a success rate describes the outcome. Anthropic's clinical-trial-protocol skill classes survival and time to progression as time-to-event endpoints, and its sample size section (9.2) has a separate list for them, used if applicable.

The protocol gives the median time in months for the control group (M1) and for the treatment group (M2), and the hazard ratio (HR) is calculated from those medians. The statistical test is the log-rank test. Both the accrual period and the follow-up period are stated in months. The list finishes with the number of events required, the calculated sample size per arm, and the total enrollment target.